# Design note: start-up handling for a host on the Claude Agent SDK for TypeScript

**Scope.** This note covers how our host application launches Claude Code through the SDK and how it reports a failed launch. The target is SDK 0.3.321.

**Runtime floor.** We require Node.js 18.14.0 or later. SDK version 0.3.311 raised the supported minimum to that number from 18.0.0.

**Entry point.** We import from `@anthropic-ai/claude-agent-sdk/core`. Version 0.3.314 added `prewarm()` to that entry point. Because the function is alpha, we confine its use to one module.

**Order of initialization.** The `initialize` request sets up a session, and hooks are the callbacks that our host registers. Version 0.3.321 improved `resume` and `continue` so that `initialize` is read during boot, which makes it less likely that start-up work runs ahead of hook registration. The improvement applies to the bundled Claude Code binary, so we use that binary. We do not assume that the ordering is guaranteed.

**Failure reporting.** We map each startup failure reason to an operator message:

| Reason | Added in | Meaning |
|---|---|---|
| `sandbox_required_unavailable` | 0.3.314 | A required sandbox cannot run. |
| `initialize_not_first` | 0.3.317 | In a `--await-initialize` launch, the first stdin line is not the initialize request. |
| `config_file_invalid` | 0.3.318 | A configuration file read at startup isn't valid JSON. |

The second reason points to how the process was launched and what was written to stdin first. The third sends the operator to repair the JSON in a configuration file.